**Q: My Zoom App backend is Express. I assume I can set the security headers once in a middleware instead of repeating them in every route. Is that right?**

Yes. The Zoom Apps security guide in the partner-built Zoom plugin (`anthropics/knowledge-work-plugins`) does exactly that, with one `app.use` middleware that calls `res.setHeader(...)` and then `next()`:

```javascript
app.use((req, res, next) => {
  res.setHeader('Strict-Transport-Security', 'max-age=31536000');
  res.setHeader('X-Content-Type-Options', 'nosniff');
  res.setHeader('Content-Security-Policy',
    "frame-ancestors 'self' zoom.us *.zoom.us"
  );
  res.setHeader('Referrer-Policy', 'same-origin');
  next();
});
```

This example sets four of the OWASP headers. The guide's table of headers that Zoom's security review requires has a fifth, `X-Frame-Options: ALLOW-FROM zoom.us` for legacy frame control, which the sample middleware does not set.